**Q: I'm looking for the database that the healthcare plugin's contracts skill writes to. I assume it's in a `contracts` folder somewhere under `~/.claude`?**

No, the directory is named after the server, `documents`, rather than the skill, `contracts`. The contracts engine in anthropics/healthcare keeps its SQLite data here:

```
~/.claude/data/healthcare/documents/data.sqlite
```

That one database is shared across checkouts of the repository. The contracts `verify` skill says the file is safe to delete, and the server's schema version check tells users to do the same thing. Names of corpora, the sets of contract documents, are stored in the `corpus_documents.corpus` column, and the skill says to query that column before assuming what a corpus is called.